Settings updates in the Claude Tag API are all-or-nothing. The rule covers both Slack channels and Slack workspaces: when the API rejects a single setting in a request, it stores none of the settings that the request contained. After a rejection, fix the offending setting and send the others again along with it. The Claude Tag API, which configures Claude in Slack, is a beta available only to Claude Enterprise organizations.